**`--relogin` and `--clear-auth` in `mcpdo`**

`--relogin` (short form `-r`) on `mcpdo connect` clears a server's stored tokens before connecting, so the server is signed in to fresh if it requires auth. It works for HTTP/SSE servers only. `--clear-auth` (short form `-c`) on `mcpdo disconnect` closes the connection and also clears its stored tokens, so the next `connect` signs in fresh.

```bash
mcpdo connect my-server --relogin
mcpdo disconnect my-server --clear-auth
```

Both flags belong to `mcpdo`, the experimental MCP Inspector connection client.